# Anatomy of a Browser Tool Use Block in the Claude Messages API

The Claude Messages API represents a call to a browser action as a tool use block. Four of these block types are `BrowserFileUploadToolUseBlock`, `BrowserFindToolUseBlock`, `BrowserFormInputToolUseBlock` and `BrowserGetPageTextToolUseBlock`. They correspond to the actions `file_upload`, `find`, `form_input` and `get_page_text`, and all four are built from the same six fields.

The `type` field is `"tool_use"`, which is also its default. The `id` is a string that matches the pattern `^[a-zA-Z0-9_-]+$`, so it consists of one or more letters, digits, underscores or hyphens. The `caller` field, of type `ToolUseCaller`, records which party invoked the tool call: either the model directly, or a server tool on the model's behalf. The `input` holds the arguments of the action, `name` holds the action's name, and `toolset_name` is `"browser"`.

`BrowserFileUploadToolUseBlock` shows how the shared frame is filled in. Its `name` is `"file_upload"` and its `input` is a `BrowserFileUploadInput`, which sets the value of a file-input element to one or more files. Two conditions apply to that input. The target must be an element reference, meaning an identifier for an element returned by an earlier `read_page` or `find` result, and at least one of `paths` or `document_ids` is required.

Separate from the tool use blocks, the Messages API defines config objects that hold an individual action's config overrides. `BrowserFindConfig` belongs to `find`, `BrowserFormInputConfig` to `form_input`, `BrowserGetPageTextConfig` to `get_page_text`, and `BrowserHoldKeyConfig` to `hold_key`.